Someone who submits original work to the k12-teacher-skills project on GitHub, which Anthropic, PBC owns and manages, chooses how much support to give that work afterward. Three options are open: supporting it for free, charging a fee for support, or offering none. No support is expected beyond what the contributor wishes to give. This term appears in Section 6 (Support and Warranties) of the project's Individual Contributor License Agreement, version 2.2.